**Q: Empty register. Can renewal-tracker fill it from our systems?**

It can, through Mode 3, provided MCPs (the tool connections to your systems) are connected and the renewal register is empty or stale. In that case the renewal-tracker skill, from the commercial-legal plugin in Anthropic's claude-for-legal repository, runs two searches. First it queries your contract lifecycle management (CLM) system for all agreements with status "Active" and a renewal date field. Then it queries DocuSign for completed envelopes from the last 24 months whose metadata contains "subscription", "renewal" or "auto-renew". For each hit, it extracts the renewal mechanics and adds them to the register.